Two properties are worth setting up when launching a shell for the Claude API bash tool in Python. First, errors should appear in order among the normal output lines, at the point where they happened. Second, a timeout should be able to terminate all child processes, which a separate process group for the shell allows. Anthropic's `BashSession` example gets the first from `stderr=subprocess.STDOUT` and the second from `start_new_session=True`, within these `subprocess.Popen` keyword arguments:

```python
stdin=subprocess.PIPE,
stdout=subprocess.PIPE,
stderr=subprocess.STDOUT,
start_new_session=True,
text=True,
```